**Keeping a draft from passing as the current policy**

A proposed policy revision saved as `[policy-name].md` or `[policy-name]-v2.md` carries no sign that it is only a draft. To prevent confusion with the current version, the required file name includes both the word "proposed-redraft" and a date, two elements treated as load-bearing. The resulting pattern is `[policy-name]-proposed-redraft-[YYYY-MM-DD].md`. This naming rule belongs to the `/policy-redraft` skill of the regulatory-legal plugin, published in Anthropic's claude-for-legal repository on GitHub.